A potter has just photographed a new speckled mug and dreads writing the shop entry for it: the title, the search tags, the description and the right category. She wants a first version written for her, and she wants to read it over herself.

Create Listing for Etsy, a plugin in the Claude marketplace, handles this job. The potter supplies a photo and a few facts about the mug, and the plugin creates an Etsy listing from them. The listing has four parts: a title, 13 tags, a description and a category. The plugin saves the result as a draft for the seller to check, so she can review the wording and the category it chose. To start using it, she opens the plugin's marketplace page and selects "Add to Claude".